**Q: Our identity provider's access tokens are short-lived. Will a long task in our third-party Claude Desktop deployment get signed out partway through?**

Claude Desktop v1.19367.0 (2026-07-07) addressed that case. It added support for background agents in third-party (3P) deployments, and with that support long-running tasks stay signed in after your identity provider's access token expires. The access token running out in the middle of a long task therefore doesn't sign the task out on that version. If you're comparing behavior across computers, note that this support arrived with v1.19367.0 and was listed among the 3P changes.